While replaying a colleague's Cowork session, a developer at a board-game publisher notices that a rulebook draft Claude read is cut off after the setup chapter. The transcript came from the Compliance API on the company's Claude Enterprise account.

Default truncation explains this. In both local transcripts (users' machines) and remote transcripts (the cloud), each `tool_use` input and each `text` entry in a `tool_result` is truncated to 10,000 bytes by default. These are the arguments of a tool call and the text that the tool returned. On request, the limit rises to about 1 MiB each, so the developer should request the larger size when fetching sessions with long files. In local transcripts, file text that Claude reads through tools is subject to the same truncation.

The rest of the transcript consists of user prompts, returned as `text` blocks, and assistant responses, returned as text output only.